Anything's agent had to do more than produce code because the startup serves a non-technical audience. Anthropic's case study says the agent needed to handle complex workflows reliably, correct its own errors across long building sessions and maintain quality throughout. Co-founder Marcus Lowe said, "It was unclear how to go from simple tools to something much deeper." In his account the path to complex product creation became clear once AI models reached reliable instruction following, parallel tool-calling and consistent tool reliability.